`organization_id` is a parameter that every Zoho Books call takes in the business-pulse skill of Anthropic's Small Business plugin. Its value comes from `list_organizations`. The skill distinguishes Zoho Books from Zoho Desk: Zoho Desk is a separate connector, has a separate organisation ID, and feeds the support section of the pulse report rather than the Cash & Finance section.